**I start Claude Code with `--plugin-dir` pointing at a folder of plugins I'm working on. If I drop a new plugin in there, or delete one, do I need to restart?**

No restart is needed in an interactive session on Claude Code v2.1.265 or later. Adding a plugin to that folder or removing one applies immediately.

There is one case where it waits. If applying the change would trigger a full re-read, so that the conversation is reprocessed instead of read from the prompt cache, Claude Code holds the change and shows a notice telling you to run `/reload-plugins`. That command also warns and stops when the reload would cause a full re-read, and `/reload-plugins --force` applies it regardless.